**Checking a self-hosted environment's queue from a shell**

With `$ENVIRONMENT_ID` and `$ANTHROPIC_API_KEY` set, one shell command asks the Claude API for work items queued in a self-hosted environment. Because no `block_ms` wait time is passed, the request returns immediately if nothing is available.

```bash
curl https://api.anthropic.com/v1/environments/$ENVIRONMENT_ID/work/poll \
    -H 'anthropic-version: 2026-10-21' \
    -H 'anthropic-beta: managed-agents-2026-04-01' \
    -H "Authorization: Bearer $ANTHROPIC_API_KEY"
```

The command targets the beta Poll for Work endpoint. Running it by hand is not necessary, since the SDKs and CLI provide a pre-built environment worker that polls on its own.